**Call Prep and Weekly Prep Brief Compared: Two Meeting Features of the Common Room Plugin for Claude**

The Common Room plugin in the Claude marketplace has two features for getting ready to talk with people at other companies. They overlap in content but differ in how many meetings they cover and in what they offer for the conversation itself.

| | Call Prep | Weekly Prep Brief |
|---|---|---|
| Coverage | Any meeting, prepared beforehand | Every external call in the next seven days |
| Company information | Company snapshot | Company context |
| People | Attendee profiles | Attendee profiles |
| Signals | Recent signals | Signal highlights |
| Guidance | Talking points | Recommended objectives |

Call Prep gathers its four items ahead of a meeting. Weekly Prep Brief generates a briefing that spans the coming seven days, and its stated scope is external calls.

Attendee profiles are the element that both features name in the same words. The clearest difference lies in the last row: Call Prep supplies talking points, whereas the weekly briefing supplies recommended objectives.

Signals appear in both columns because of how the plugin's listing describes its outputs overall. The listing says that weekly briefings, along with the targeted prospect lists and strategic account plans that the plugin can also produce, are grounded in real signal data. It names product usage, engagement, and intent signals as the origin of that data, and it claims that "every output reflects what's actually happening in your accounts."